The AI-native SDLC playbook, a Claude Academy course about the software development lifecycle (SDLC), is written for large enterprises and especially for regulated ones. In such organizations the review queue cannot be allowed to build, and code cannot ship under-reviewed. The playbook's plays assume that the reader can change how the organization plans, reviews, tests, and deploys, not only how it writes code.